Hye-jin, a hobbyist game developer, uses Claude Code on an old Windows PC. She worries that a stray delete command could wipe her personal folder, and she is tired of waiting because Git Bash needs more than 10 seconds to start.

Claude Code 2.1.348 addressed both on Windows. It added a check that refuses an `rm` of the home folder typed directly in a Git Bash command. The check is limited: it does not cover an `rm` inside a script, in `bash -c` or in PowerShell.

The release also improved Bash command speed on some slow PCs where Git Bash takes over 10 seconds to start. That comes with a new requirement on those machines: `ssh` now needs an SSH agent for keys with a passphrase. Hye-jin's key has a passphrase, so she needs an agent.